**Q: We moved our anthropics/commerce-agents shopping agent from an older Claude model to `claude-sonnet-5-5`, and now the written reply shows up after the components instead of before them. Did we break something?**

Nothing is broken. That order is how the turn loop in anthropics/commerce-agents works on the 5.5 models: the reply's text comes after the components, in a round of its own. On earlier models the order is reversed. The text comes ahead of the components, and the chips end the turn, a behavior named `close_on_presentation`. The repository's deployment guide also notes that models after Claude 5.0 return text written beside a tool call as a hidden thinking block. The config's `append_only_history`, true for those models, picks the loop.